Timing and length both deserve a look when a Claude API application isn't getting the cache reads it expects. A follow-up call may have arrived after the default 5-minute window, or the marked content may be shorter than the threshold for the model and platform in use. In troubleshooting Claude's prompt caching, these two checks are the cache lifetime and the minimum number of cached tokens.